The QuickDesign skill's worst case for reference images is a 3-segment video in which every segment requires a distinct prop or pose state. Such a video can need 3 separate nano-banana image edits, about 72 credits in total, plus 3 reference-to-video (R2V) calls. The skill directs Claude to surface that cost in the plan summary, so the user can choose to simplify the narrative arc if cost is a concern.